**Claude Tag starters for a Slack discussion**

Three Claude Tag starter prompts, short messages to paste and adapt, work from a discussion in Slack. The catch-up starter is:

```text
what got decided in this thread, and what's still open?
```

The artifact starter is:

```text
turn this thread into a one-page decision doc
```

The project-tracking starter is:

```text
where are we on the migration? What's blocked and on whom?
```

Swap in your own project name where the last one says "the migration".